**Q: Someone attached a PDF to a Claude chat. Where does it show up when I fetch the messages through the Compliance API, and how do I get the file itself?**

Look at the message's `files` array in the Claude Compliance API's Get chat messages response. It lists binary attachments uploaded by the user and can be null. Each entry includes `id`, `filename` (the display name), `created_at`, `mime_type` (for example `application/pdf`) and `md5`.

The `md5` value is the lowercase hex MD5 of the file's preferred downloadable variant, as recorded at upload time. It is null when no stored hash is available, so handle that case. `mime_type` can also be null.

These entries are metadata. Download the content with:

```
GET /v1/compliance/apps/chats/files/{claude_file_id}/content
```